The escalation reconciliation in the `stakeholder-summary` skill, from the commercial-legal plugin in Anthropic's claude-for-legal repository, comes down to one subtraction. N is the number of approvers the upstream contract review named. M is the number of drafts produced by `escalation-flagger`, the skill that routes findings to approvers. The skill states the rule this way: "If N approvers were named and M drafts exist, (N − M) escalations have not been routed." Claude works this out before producing the summary.